**Configuring project settings when a Claude Code session begins**

Detecting and configuring project-specific settings automatically calls for a hook that runs when a Claude Code session starts. The event for this is SessionStart. A hook of type "command", registered under that event with the matcher "*", runs the following:

```bash
bash ${CLAUDE_PLUGIN_ROOT}/scripts/load-context.sh
```

The script holds the project-specific logic, while the hook entry only names the command. Anthropic's plugin-dev plugin lists this arrangement as Pattern 3 in references/patterns.md of its hook-development skill, under the name Context Loading.